Streaming a Claude API response does not mean giving up the whole message object. A TypeScript application can process events as they arrive and still obtain a full `Anthropic.Message` afterwards. The Anthropic SDK provides it through `await stream.finalMessage()`, called on a stream opened with `client.messages.stream()`:

```typescript
const stream = client.messages.stream({
  model: "claude-opus-5-6",
  max_tokens: 64000,
  messages: [{ role: "user", content: "Write a story" }],
});

const message = await stream.finalMessage(); // complete Anthropic.Message
```